A middleware function declared with plain `def` needs three changes before the Anthropic Python SDK's async client will take it. The declaration becomes `async def`, the forwarding call gains `await`, and the annotations `CallNext` and `APIResponse` give way to `AsyncCallNext` and `AsyncAPIResponse`. These changes are required because `AsyncAnthropic` takes async middleware and no other kind.

```python
async def status_middleware(request, call_next):
    response = await call_next(request)
    print(response.status_code)
    return response
```